**The Recently blocked tab and policy denials**

**Recently blocked** is a tab in the `/permissions` dialog of a Claude Code terminal session. It lets you inspect actions that auto mode stopped; auto mode is the setting in which a classifier vets tool calls instead of prompting you. When a denial shows a policy name such as `[Unauthorized Access]`, the name is only a category, so run `/permissions`, open this tab and read the blocked call there. The same call can also be read directly in the conversation.